**How a site records an adverse event, per Anthropic's clinical trial protocol skill**

Protocols drafted with the clinical trial protocol skill from Anthropic's life-sciences repository describe this procedure for an adverse event (AE).

1. **Receive the report.** Participants are instructed to report new symptoms right away, and they carry a wallet card with a 24/7 contact number.
2. **Record it within 24 hours of awareness.** Every AE goes into the participant's medical record (source documentation) and the electronic Case Report Form (eCRF).
3. **Complete the fields.** Capture the AE term in the participant's words, then translate it to medical terminology. Add start and stop dates, severity as a Common Terminology Criteria for Adverse Events (CTCAE) Grade 1-5, and seriousness (yes or no for meeting serious adverse event, or SAE, criteria). Give the relationship as Not Related, Unlikely, Possible, Probable or Definite. Finish with action taken, outcome (resolved, resolved with sequelae, ongoing, fatal) and treatment given.
4. **Code the event.** All AEs are coded in the Medical Dictionary for Regulatory Activities (MedDRA), in the version that the protocol specifies. Each receives a Lowest Level Term (LLT) and a Preferred Term (PT), plus a System Organ Class (SOC) for analysis.
5. **Send non-serious AEs on schedule.** They go to the sponsor by scheduled data transmission, typically weekly or monthly, and the sponsor monitors for trends and signals.
6. **Use the SAE form for serious events.** It holds the study ID, initials, age and sex; the event term, start/stop dates and outcome; the seriousness criterion met; CTCAE grade; relationship; expectedness; action taken with the intervention; concomitant medications and procedures; and an investigator narrative of the event and its clinical course.